**Avoiding queries rebuilt from nothing**

An engineer named Tomás maintains an agent that answers questions about shipments for a logistics firm. Each time someone asks, the agent works out afresh how to calculate the figures and how to combine the tables, even though the data team defined all of that long ago. He would like it to stop repeating the work.

Omni Analytics, an AI analytics platform listed in the Claude Marketplace, claims to increase agent efficiency for this reason. Omni keeps a semantic model, a governed set of definitions for an organization's data, which includes metrics and joins (the links between tables). According to Omni, Claude reuses the metrics and joins defined in that semantic model instead of compiling every query from scratch. If Tomás's firm defines its shipment metrics and joins in Omni, Claude can draw on them.